A developer building an MCP client in Rust read the older SEP-1627 (Conformance Testing) and went looking for its language-neutral test fixtures, hoping to load them straight into his own test runner. He cannot see them mentioned in the newer process.

They were dropped from the design. SEP-2484, the Final Process proposal for the Model Context Protocol created 2026-03-27, superseded SEP-1627 and did not carry forward its golden-trace approach. The model it adopted is scenarios and checks: a scenario lives in the conformance repository, is authored in TypeScript, and contains checks that exercise a proposal's normative requirements. The trade is deliberate, giving up language-neutral fixtures in exchange for runtime expressiveness. He should plan around scenarios rather than golden traces. SEP-1627's protocol-debugger ideas were not discarded; SEP-2484 called them valuable future work.